**Does the kind of MCP server limit the deferral exemption?**

Claude Code places no server-type restriction on exempting an MCP server from tool search, the default behavior that defers MCP tools until Claude needs them. Whether the server is an HTTP server or another type, the same configuration field applies. That field is `alwaysLoad`, and setting it to `true` in the server's entry loads its tools into context without a search step.